**Q: Zoom Meeting SDK, Windows, auth failing. Which error codes does the Zoom plugin's auth listener template recognize?**

Three failure codes have their own messages. The `AuthServiceEventListener` C++ template, part of the Windows Meeting SDK reference in the partner-built Zoom plugin in Anthropic's knowledge-work-plugins repository, switches on the `AuthResult` value passed to `onAuthenticationReturn`. `AUTHRET_KEYORSECRETEMPTY` means the SDK Key or Secret is empty, `AUTHRET_JWTTOKENWRONG` means the JWT token is invalid, and `AUTHRET_OVERTIME` means authentication timed out. Any other failure code falls to the default branch, which logs a generic failure along with the code.

```cpp
case AUTHRET_KEYORSECRETEMPTY:
    std::cerr << "SDK Key or Secret is empty" << std::endl;
    break;
case AUTHRET_JWTTOKENWRONG:
    std::cerr << "JWT token is invalid" << std::endl;
    break;
case AUTHRET_OVERTIME:
    std::cerr << "Authentication timeout" << std::endl;
    break;
default:
    std::cerr << "Authentication failed: " << ret << std::endl;
```